An operations manager at a furniture retailer is looking at a file Claude generated and wants to read the exact message that produced it. The developer helping him has the file's metadata, which names a chat.

The Claude Compliance API finds the message in two steps. First, the developer reads `claude_chat_id`, the chat the file belongs to, from the generated file's metadata. The method works only when that field is set; it is null when no chat is recorded for the file. Second, she fetches that chat's messages:

```
/v1/compliance/apps/chats/{claude_chat_id}/messages
```

She then matches on `generated_files[].id`, comparing those values with the `id` of the file in question. The message whose `generated_files` list contains that ID is the one that produced the file.